**Update Google-Managed Project Data Controls: method and URL**

Update Google-Managed Project Data Controls is a beta endpoint of the Claude API. It turns a Google Cloud project's customer-managed encryption key control or customer-owned storage control on or off, and it changes the key or bucket set for a region. The call is a POST request:

```
POST https://api.anthropic.com/v1/organizations/providers/google/projects/$PROJECT_NUMBER/data_controls
```

The `$PROJECT_NUMBER` segment takes the project's number, such as `123456789012`, and not its project ID. The calling organization must have proved that it owns the project, and only one organization at a time can have controls turned on for it.